An administrator at a publishing house, Mei, archived several Claude workspaces after a project ended. Later she pulls the workspace list of a telemetry destination and is surprised to find the IDs of those retired workspaces among the results. She wonders whether the archiving failed.

Their presence in this list is normal. The Claude API's List Telemetry Destination Workspaces endpoint, `GET /v1/organizations/telemetry_destinations/{destination_id}/workspaces` in the beta organization API, includes archived workspaces in what it returns. An entry in the `data` array therefore does not show that its workspace is still active. If Mei's report should count only live workspaces, she needs to compare each entry's `workspace_id` with her record of archived workspaces herself. The only query parameters this endpoint lists are `limit` and `page`, which control paging.